**What `max_tokens` should I use for an agent on Claude Opus 5 or Claude Opus 4.8 at the top effort levels? My usual value is pretty small.**

Raise it considerably. With effort, the Claude API parameter that controls how many tokens the model spends, set to `xhigh` or `max`, both Claude Opus 5 and Claude Opus 4.8 need a large `max_tokens`. The extra space lets the model think and take action across its subagents and tool calls.

A sensible first value is 64k tokens. Treat that figure as a starting point, and adjust it once you see what your workload needs.